A backend developer at a travel agency wants Claude to write a script that looks up many bookings through her company's own function. She worries that once a script makes those lookups, the individual calls will vanish from the API response and she will have nothing to inspect.

Programmatic Tool Calling (PTC) on the Claude API lets Claude write code that calls tools inside the Code Execution environment, and the calls stay visible. In the Claude Cookbook's PTC example, published November 24, 2025 and run on `claude-sonnet-4-6` with the Anthropic Python SDK, every tool call made by Claude's code appeared as a separate Tool Use block. Each block carried an ID starting with `toolu_`, the tool name and the JSON input. One had the ID `toolu_01EaaJ3SikeniibPsEdAqXo8`, the name `get_custom_budget` and the input `{"user_id": "ENG003"}`. The cookbook's visualizer labelled its caller "code execution environment".